**Q: Who founded Qualified Health, and what's their background?**

Justin Norden, MD, a physician and computer scientist, founded Qualified Health to help health systems deploy AI safely and at scale across clinical and administrative operations. His previous company focused on algorithm safety and trust in high-risk environments before it was acquired for autonomous vehicle applications. Anthropic's case study on Qualified Health and the University of Texas System says that background shaped the company's approach, which is to build the infrastructure needed to monitor, validate and govern AI performance in high-risk healthcare settings.